**Decision guide: which Claude Tag bundle call to make when you hold a bundle ID (Anthropic Go SDK)**

A Claude Tag bundle is an organization resource identified by a bundle ID. In anthropic-sdk-go, all the beta methods below sit under `client.Beta.Organization.ClaudeTag.Bundles` and take `ctx`, a `bundleID` string and a params struct. Paths are relative to `/v1/organizations/claude_tag/bundles/{bundle_id}`.

**To add a credential,** call `Credentials.New` with `anthropic.BetaOrganizationClaudeTagBundleCredentialNewParams`. The request is POST `/credentials`, and the result is `*anthropic.BetaClaudeTagBundleCredential`.

**To add a domain,** call `Domains.New` with `anthropic.BetaOrganizationClaudeTagBundleDomainNewParams`. It posts to `/domains` and gives back `*anthropic.BetaClaudeTagBundleDomain`.

**To add a target,** call `Targets.New` with `anthropic.BetaOrganizationClaudeTagBundleTargetNewParams`. This is POST `/targets`, and the result is the union type `*anthropic.BetaClaudeTagBundleTargetUnion`.

**To see which credentials, domains or targets the bundle has,** call the matching `List`, which sends GET and returns a cursor page:

| Method | Path | Return type |
|---|---|---|
| `Credentials.List` | `/credentials` | `*pagination.PageCursor[anthropic.BetaClaudeTagBundleCredential]` |
| `Domains.List` | `/domains` | `*pagination.PageCursor[anthropic.BetaClaudeTagBundleDomain]` |
| `Targets.List` | `/targets` | `*pagination.PageCursor[anthropic.BetaClaudeTagBundleTargetUnion]` |

**To read or change the bundle's plugins,** don't look for `New` or `List`, because `Plugins` has just two methods on `/plugins`. Reading is `Plugins.Get`, a GET that takes `anthropic.BetaOrganizationClaudeTagBundlePluginGetParams`. Changing is `Plugins.Update`, a POST that takes `anthropic.BetaOrganizationClaudeTagBundlePluginUpdateParams`. Either one returns `*anthropic.BetaClaudeTagBundlePlugins`.